Each client of a freelance bookkeeping tool needs different command-line utilities, and installing them all on one shared machine has become a tangle. The developer would like every Claude agent run to get its own fresh place to work on the company's infrastructure.

Claude Managed Agents supports this through self-hosted sandboxes (beta), using the pattern of one sandbox per session. A session is created against a `self_hosted` environment, and Anthropic enqueues it as a work item:

```python
session = client.beta.sessions.create(
    agent=agent_id,
    environment_id=environment_id,
)
```

That Python SDK call supplies the work. Three methods can launch a separate sandbox for each session: the Helm chart on Kubernetes, a spawn script, or the SDK poller. A team on Kubernetes should use the Helm chart; the bookkeeping developer, who has no cluster, chooses between the spawn script and the SDK poller.